The context reassurance is a short instruction for harnesses that have to show context-budget counts, such as a remaining-token countdown, to Claude Fable 5. Those counts can occasionally lead the model, in very long sessions, to suggest a new session, offer a handoff or trim its work. Adding this text helps:

```text
You have ample context remaining. Do not stop, summarize, or suggest a new session on account of context limits. Continue the work.
```